**Q: I've used `task_budget` on the Claude Messages API. Is the budget on a Managed Agents session just the same thing under another name?**

No, they are separate features. A session budget in Claude Managed Agents is a hard spending cap on one session, denominated in dollars and enforced by the platform. Its amount is a string of cents, so `"500"` means $5. The Messages API's `task_budget` is advisory and counted in tokens: the model uses it to pace itself within one agentic loop. Choose a session budget when you want the platform to stop new work at a spending limit. With the Python SDK's beta sessions API:

```python
session = client.beta.sessions.create(
    agent=AGENT_ID,  # ID of an existing agent
    environment_id=ENVIRONMENT_ID,
    budget={
        "type": "limit",
        "max_list_cost": {"amount": "500", "currency": "USD"},  # $5.00
    },
)
```